Rafael spends his afternoons copying functions out of his editor, pasting them into a chat window in his browser, and then copying suggestions back. The assistant never sees the rest of his project, and he is tired of ferrying code between windows.

Claude Code works differently. Anthropic's article on agentic coding contrasts it with web-based chatbots, which analyze code snippets pasted into a browser. Claude Code operates directly in the developer's terminal or IDE (integrated development environment) and has full access to read and modify the codebase. For Rafael, that means the tool works on the project files where they live instead of on pasted fragments. The same article calls Claude Code "the most comprehensive solution for developers" who are ready to adopt agentic coding, the approach in which AI agents carry out entire tasks; that description is Anthropic's own.